Reading or changing a single existing environment on the Claude platform starts with its ID, which goes into the URL in place of `{environment_id}`. A GET request fetches the environment, while a POST request modifies its configuration. In the beta Environments API, the first call is named Get Environment and the second is named Update Environment.

```
GET  /v1/environments/{environment_id}   (Get Environment)
POST /v1/environments/{environment_id}   (Update Environment)
```